**How Git access works in self-hosted Claude Managed Agents**

Self-hosted Claude Managed Agents runs agent sessions through a server that you operate. Access is requested through your Anthropic account team. Each session has a sandbox, the isolated environment in which the agent works, and a session can begin with one of your Git repositories already cloned into it. The agent can then read the code and push changes.

The sandbox does not hold the credential for the repository. Your self-hosted server sits between the sandbox and the Git host, such as GitHub. It relays the Git traffic and adds your access token as the traffic passes through, so the token never enters the sandbox.

The set of reachable hosts is closed by default in the sense that sessions can use only the Git hosts you allow. Hosts are listed in the server's settings file under `git.allowed_hostnames`, and branches that agents may push to go under `git.allowed_push_refs`:

```yaml
git:
  allowed_hostnames:
    - github.com
  allowed_push_refs:
    - refs/heads/agent/
```

After editing the file, you apply the change.

The relay has a consequence for network planning. The server opens its connection to the Git host directly, and Git traffic does not use `HTTPS_PROXY`. Setting that variable will not carry clones or pushes, so your network has to permit the connection from the server to the host.

A repository is tied to a particular session at creation time, through a `github_repository` resource that carries the repository's HTTPS URL and the access token. The name mentions GitHub, but the same resource type serves every Git host.